Which Anthropic CLI command accepts `--dry-run`, `--yes`, `--force`, `--prune`, `--upgrade` and `--lock-file`, and also works with a file called `claude-lock.json`? It is the command that manages Claude Platform agents, environments, skills, memory stores, vaults and deployments as files in version control. Its name is `ant apply`, and a call with one flag looks like this:

```
ant apply --dry-run
```